An infrastructure architect wants to know how many Claude tokens come from federated identities compared with service accounts. She tries to assemble a list of IDs to filter on and finds none for the federated ones.

Federated identities have no tagged ID, so the `actor_ids[]` filter of the Claude API's beta endpoint `GET /v1/organizations/analytics/usage` cannot select them. The `actor_types[]` filter is the way: it selects usage attributed to kinds of identity and accepts `api_actor`, `federated_actor`, `service_account_actor` and `user_actor`. Adding `group_by[]=actor_type` breaks the values out per kind:

```
GET /v1/organizations/analytics/usage?starting_at=2026-03-01T00:00:00Z&actor_types[]=federated_actor&actor_types[]=service_account_actor&group_by[]=actor_type
```

Users, service accounts and API keys do have tagged IDs (`user_...`, `svac_...`, `apikey_...`) for `actor_ids[]`. The endpoint requires a `read:analytics` API key or an Admin API key and returns a 400 to organizations with HIPAA readiness enabled.